**Q: Enterprise plan, Claude Science. Opened a `.tex` file from Claude and there's only code, no PDF. How do I get one?**

On Enterprise plans, or when a file opens with an **Edit** button, a `.tex` file from Claude always shows its **Source**, but it shows a **PDF** only if Claude compiled one. For a file that was made in the cloud, you can produce the PDF yourself by selecting **Make PDF**. If a PDF exists but is out of date, select **Recompile** instead. Those two options apply to files made in the cloud. On Team and Enterprise plans, the LaTeX editor needs **Artifacts** turned on.